**Comparing Claude's results with and without a plugin**

To see what difference a Claude plugin makes, a developer writes eval cases and has them run so that Claude's output can be compared in two conditions: plugin present and plugin absent. These runs have a cost, since every one of them is a real model call that draws on plan usage or adds to the API bill. The Claude Code command for this comparison is:

```
claude plugin eval
```